A museum's help-desk tool lets staff paste an identifier to look up one build of the exhibit-guide plugin. Both of yesterday's failed lookups showed "something went wrong", although one person typed `spring-build` and the other pasted a real ID copied from the gift-shop plugin.

The Claude Enterprise Plugins API separates these two mistakes by status code. Version IDs start with `pluginver_`. If the `{version}` path value doesn't have that prefix, as with `spring-build`, the response is `400`. If it has the prefix but isn't a version of the plugin in the path, as with the gift-shop ID, the response is `404`.

The one unprefixed value allowed is the literal `latest`, and only where an endpoint accepts it. `GET /v1/organizations/plugins/{plugin_id}/versions/latest` works, but the `/content` download needs a real ID. The tool can show "wrong format" for `400` and "not a build of this plugin" for `404`.